The monthly API credits from a Claude Max, Ultra, or Team plan can run out before the next ones arrive, and the result depends on the linked Claude Console organization:

- An organization that has purchased credits keeps making requests, now paid from the purchased balance.
- An organization with no credits of any kind has its Claude API requests stop until the next monthly API credits arrive.
- An organization invoiced through Anthropic sales is billed as usual for usage beyond the API credits.